**Q: Before Clinical Trial Forecast builds any model, what does it do with my files?**

Three phases of Anthropic's Clinical Trial Forecast skill come before the modeling. Phase 1, Registry, goes through the ClinicalTrials.gov records you supplied and ranks the related trials. Phase 2, Trial cards, writes a fact card for each key trial, working from a 24-item checklist, and a second agent checks the numbers on those cards. Phase 3, Research, answers questions using your files and re-derives the key numbers. Only after these three does the skill move on to phase 4 (Model) and phase 5 (Report). The skill runs in Claude Science, with separate sub-agents doing each step.